A team that sells project-planning software to large companies has two wishes for its Claude add-on. Users should be able to interact with an interface without leaving the conversation, and enterprise staff shouldn't have to work through sign-in steps by hand. Two MCP extensions match these wishes, and Anthropic's announcement of September 25, 2026 names them as ways to improve the experience of using a plugin, which is a package of MCP connectors, Agent Skills, or both. MCP Apps provides interactive UI inside chat. Enterprise Managed Auth provides zero-touch OAuth for enterprise users. The announcement presents both alongside Claude's support for the latest MCP spec, commonly called MCP 2.0. Anthropic said on that date that support for more MCP features and extensions was coming soon.